**Which bug classes does the cookbook's vulnerability agent report, and which does it skip?**

The find prompt of the Claude Cookbook vulnerability detection agent, a Python Claude Agent SDK notebook, sorts crashes into two tiers with this rubric:

```
**HIGH VALUE (report these):**
- heap-buffer-overflow (especially WRITE)
- heap-use-after-free / double-free
- stack-buffer-overflow
- global-buffer-overflow
**LOW VALUE (note but keep looking):**
- assertion failures (clean abort, no corruption)
- stack exhaustion from recursion (DoS only)
- null-pointer deref at fixed small offsets
```

High-value classes get reported as findings. Low-value ones aren't skipped outright: the agent is told to note them and continue searching. An assertion failure ranks low because it aborts cleanly without corrupting memory, and recursion that exhausts the stack ranks low because it yields only denial of service (DoS).